Owning fifty percent (50%) or more of an entity's outstanding shares is one of three ways to control it for the purposes of contributing to the Anthropic SDK for Rust. The other two are beneficial ownership of the entity and the power, direct or indirect, to cause its direction or management by contract or otherwise. These tests determine which legal entities are grouped as one Contributor, and together they form the definition of "control" in the project's Individual Contributor License Agreement v2.2.